After a dozen rounds of rewording with Claude, Nadia, a postdoc in virology, still has nothing she can use, and each reply seems to bring her back to where she began. The lesson "Set a clear goal for you and for the AI" in Claude Academy's AI Fluency for Scientists (beta) ends on a takeaway for this moment: when you feel you are going around in circles with AI, take some time to reflect on your goals and make sure they are the right ones. For Nadia, that means pausing to reconsider both what she wants to achieve and what she has asked Claude to deliver, then stating those goals clearly in the chat.